A platform engineer at an online retailer is configuring a shared HTTP wrapper that her team uses for Claude API calls. Before she adds the call that retrieves their batch jobs, she wants to know which request headers that call defines so the wrapper can pass them through.

List Message Batches (`GET /v1/messages/batches`) accepts two headers of its own, and both are optional strings: `anthropic-version` and `anthropic-workspace-id`. A typical direct call sends the version header next to the API key:

```bash
curl https://api.anthropic.com/v1/messages/batches \
    -H 'anthropic-version: 2026-10-21' \
    -H "Authorization: Bearer $ANTHROPIC_API_KEY"
```

The example request for Claude Platform on AWS also includes the second header, written as `-H "anthropic-workspace-id: $ANTHROPIC_AWS_WORKSPACE_ID"`. Her wrapper should allow both headers and accept either one being absent.